**Where outcome evaluations show up in a session trace**

An outcome evaluation in a Claude Managed Agents session is traced as its own OpenTelemetry span, nested with the rest of the agent's work. Its neighbors are the spans for model requests and for tools that the API runs, though the tool span entry of the span reference lists cases in which a tool gets no span there. The session also has one span per Sessions API request. The container for evaluations, model requests and API-run tools is the turn span, created once per agent turn.